Sometimes a Claude Code cloud session would clone your repository from its remote, but you want it to start from an uploaded bundle of your local copy. One variable overrides the choice. Running `CCR_FORCE_BUNDLE=1 claude --cloud "Run the test suite and fix any failures"` bundles and uploads the local repository in place of the clone, because `CCR_FORCE_BUNDLE` is set to `1`. A repository sent this way has to meet the usual bundle limits, including the 100 MB size limit.